**Is a 2048-token advisor cap tight or generous?**

The answer comes from per-call usage data. A consult that produced 700 tokens under a 2048 cap had ample room, while one that reached about 2,000 nearly hit the ceiling. To get that number for a response from the Claude Messages API, open `usage.iterations`, find the `advisor_message` entry for the call, and read `output_tokens`. The cap itself is `max_tokens` on the beta advisor tool (`advisor_20260301`), through which an executor model gets guidance from a stronger advisor model.